**Comparison: a first connection versus a reconnect to a Managed Agents session (Go SDK)**

A Go client following a Claude Managed Agents session through `client.Beta.Sessions.Events` (beta) needs more machinery the second time it connects than the first.

| Concern | First connection | Reconnect mid-session |
|---|---|---|
| Iterators | `stream` only | `stream` plus `history` from `ListAutoPaging` |
| Error checks | `stream.Err()` | `history.Err()` after the history loop, `stream.Err()` after the live loop |
| Repeated events | No seen set | Skipped by event `ID` |
| Paused `ask` calls | Answered as they stream in | Answered as they stream in, and also when found unanswered in history |

The added part sits between opening the stream and reading from it:

```go
stream := client.Beta.Sessions.Events.StreamEvents(ctx, session.ID, anthropic.BetaSessionEventStreamParams{})
defer stream.Close()

seenEventIDs := map[string]struct{}{}
history := client.Beta.Sessions.Events.ListAutoPaging(ctx, session.ID, anthropic.BetaSessionEventListParams{})
for history.Next() {
    seenEventIDs[history.Current().ID] = struct{}{}
}
if err := history.Err(); err != nil {
    panic(err)
}
```

From there the live loop looks up each event's `ID` in `seenEventIDs`. A hit means `continue`. A miss means the ID is recorded first and the event is processed afterwards. Both versions release the stream with `defer stream.Close()`.

The last table row deserves attention. An evaluated permission of `ask` marks a tool call that is paused until your program allows or denies it. The snippet above only collects IDs, so the program needs additional handling for any `ask` call in the history that has neither a confirmation nor a result. It answers that call as the regular stream loop does, by sending an `OfUserToolConfirmation` event with an allow or deny `Result`.